Google's "Access blocked" page can appear in place of the Claude Console when you try to open it for Claude Models on Google Cloud (Anthropic managed). It displays an error code, for example `admin_policy_enforced` or `access_not_configured`. It can also include a note from your administrator or an option to request access. Clearing the block is a job for an administrator with the **Service Settings** privilege, who allows the Claude Console app in the Google Admin console.